After an eval-based latency search on a Claude API workload, the user needs one place to look up any lever, whether it was kept or never tried. Each lever looked at gets its own row, running from the option and what it moves through its status and result to a note on the route that measured it and on what a trade gives up. Laid out under `Option | What it moves | Status | Result: seconds, quality, cost | Note`, these rows form the options table.